**A Conversation About a Webhook-Fed Timeline**

Two engineers are planning a page that shows what their Claude Managed Agents did each day. It is fed by webhooks, the notifications that Anthropic POSTs when a resource changes state.

**Ines:** I was going to sort rows by the `webhook-timestamp` header.

**Rafael:** That header dates the delivery attempt. It gets a new value on every retry so that the SDK's five-minute freshness check keeps passing. Sort on `created_at` from the payload, which is when the event took place.

**Ines:** For idle sessions I want a column saying why the agent stopped. Is that in the body?

**Rafael:** No, and retrieving the session won't give it to you, because the session object has no `stop_reason` field. List the session's events and read it from the latest `session.status_idle` event.

**Ines:** Then a row for each memory the agent edits. I'll subscribe to `memory_store.updated`.

**Rafael:** That type is absent on purpose. Stores emit `memory_store.created`, `memory_store.archived` and `memory_store.deleted`, but individual memories and memory versions send no webhooks. Poll the memory-versions endpoints for those rows. An environment's self-hosted work items are silent as well.

**Ines:** Last one. If I subscribe to `agent.updated` today, will last week's versions fill in?

**Rafael:** They won't. An event goes to the endpoints subscribed to its type at the moment it's emitted, and there is no backfill. The same holds for any stretch when our endpoint is disabled: those events aren't replayed. Subscribe now to the types the page will need.